Deleting every `web_tools` setting is the fix in self-hosted Claude Managed Agents, on an upgrade from 0.16.0 or earlier, for an `anthropic-messages` model gateway that rejects web tools and so can make model calls fail. The deletion affects agents in two ways. An agent that names a web tool and leaves it on is refused by your server. Any other agent loses the web tools silently, without an error.